**As a lawyer I can't rely on an answer I can't trace. Someone told me GC AI links its conclusions back to the underlying text. True?**

Yes. Verifiability is a central design principle of GC AI, the Claude-powered platform for in-house legal teams, according to Anthropic's case study. A feature called Exact Quote links conclusions directly to source text, so a lawyer can trace each finding to where it originated. Separately, the platform's integrated search surfaces primary and secondary legal materials and produces complete citations to specific statutes, regulations, and official guidance. Lawyers still review the output, check the reasoning, and confirm the relevant legal sources before finalizing advice or documents.